In "How Anthropic enables self-service data analytics with Claude" (June 3, 2026), Anthropic presents large language models as an additional path to self-service analytics, one that avoids the problems of wide denormalized tables and of ringfenced user environments. The article attaches a warning: pointing Claude at a warehouse and letting the agents execute "can create a false sense of precision." That setup separates stakeholders from the underlying infrastructure, documentation and expertise that previously steered them toward carefully curated datasets.